Kwame manages the on-call programme at a logistics company. When an urgent problem is handed up to someone more senior, he cares about who it goes to, whether anyone answers, and how the numbers look over time. He is checking whether an add-on for Claude has anything built for that handoff.

The incident.io connector for Claude lists six escalation tools on its Claude marketplace page:

```
escalation_list
escalation_show
escalation_respond
escalation_stats
escalation_path_list
escalation_path_show
```

Four of them are about escalations themselves: escalation_list, escalation_show, escalation_respond and escalation_stats. The other two, escalation_path_list and escalation_path_show, are about escalation paths. The listing also says the connector can ack (acknowledge) pages and analyze escalation response rates across an organization, which are the concerns Kwame brought. He can add it with the "Add to Claude" option on the listing.